# How to Register a Bot Endpoint URL for a Zoom Team Chat Chatbot

These steps follow "Webhook Architecture", the guide to Team Chat webhooks for interactive chatbots found at `skills/team-chat/concepts/webhooks.md` in the partner-built Zoom plugin for Claude (GitHub repository anthropics/knowledge-work-plugins). The Bot Endpoint URL is the address to which Zoom POSTs webhook events, and setting it up is a one-time job with two steps.

**Step 1. Configure the URL in Zoom Marketplace.** The guide shows an ngrok HTTPS address for development and the developer's own domain for production:

- Development: `https://abc123.ngrok.io/webhook`
- Production: `https://yourdomain.com/webhook`

**Step 2. Verify the endpoint.** Saving the URL causes Zoom to send a validation request. Its purpose is to confirm that you control the endpoint. The event is named `endpoint.url_validation`, and its payload carries a `plainToken`:

```javascript
{
  "event": "endpoint.url_validation",
  "payload": {
    "plainToken": "xyz123abc"
  }
}
```

Your server must reply with JSON holding two fields. One is the same `plainToken`, unchanged. The other is `encryptedToken`, the HMAC-SHA256 hex digest of the `plainToken`, keyed with your secret token. The plugin's implementation takes that secret from the environment variable `ZOOM_VERIFICATION_TOKEN` and answers with HTTP 200:

```javascript
function handleUrlValidation(req, res) {
  const { plainToken } = req.body.payload;
  
  const encryptedToken = crypto
    .createHmac('sha256', process.env.ZOOM_VERIFICATION_TOKEN)
    .update(plainToken)
    .digest('hex');

  return res.status(200).json({
    plainToken,
    encryptedToken
  });
}
```

Zoom sends the same event when you change the URL later, so the handler is needed again when you move from the ngrok address to the production one.